Starting from an empty file, a Go developer for a wedding-photography studio wants her agent to sign in to outside tools. She cannot tell whether the login comes first or the thing that holds it, or where in the client either one is found.

Claude Managed Agents keeps such logins as credentials inside a vault, and the Go SDK nests its namespaces the same way. `client.Beta.Vaults` covers the vault itself, with `New` and `Archive`. `client.Beta.Vaults.Credentials` covers what is stored inside, with `New` and `Update`.

The vault comes first. `client.Beta.Vaults.New` returns it, and `vault.ID` then serves two purposes. It is passed to `client.Beta.Vaults.Credentials.New(ctx, vault.ID, ...)` to add a credential. It is also listed as `VaultIDs: []string{vault.ID}` in the params of `client.Beta.Sessions.New`, which attaches the vault to that session.